**Q: Why does the stakeholder-summary skill in Anthropic's claude-for-legal repository bother checking escalations? I thought its job was just to shorten a contract review for the business side.**

A: Shortening the review is its main job, but the skill, part of the commercial-legal plugin, also runs a step called escalation-fan-out reconciliation. The reason is a mismatch between two tools. One upstream contract review can name several escalation targets across different findings, for example the Deputy GC, CISO, Privacy Officer, CFO and business owner. The `escalation-flagger` skill, which drafts the escalations, routes only one finding at a time. With nothing to compare the two, the Deputy GC might see the memo while the other four approvers never do. The reconciliation step catches that gap before the summary is produced.